A KMS access error can appear while you set up CMEK (customer-managed encryption keys) on Claude Platform on AWS, and a faulty key policy is one thing that gets exposed. The timing comes from a built-in check in which the key receives a single encrypt call and a single decrypt call. That check runs at the moment of attaching the key to a workspace.